**Firewall team wants IP ranges and ports for Claude for Government so Claude Desktop can connect. Where's the list?**

There is no IP list to hand over. Claude for Government does not publish IP addresses for its host or for its sign-in service, so both have to be allowlisted by hostname. Connections to both use HTTPS on port 443.

For the names themselves, the Claude for Government host is the same domain name you use to access Claude for Government, and your Anthropic representative can confirm it if you are unsure. The sign-in service is a separate host, which the representative provides. Ask the firewall team for hostname-based rules that allow HTTPS on port 443 to those two hosts.